A JSON parser that errors on a Claude Sonnet 5.5 reply doesn't necessarily mean the answer is wrong. For multistep tasks such as totaling figures, the model often writes its working as visible text and finishes with JSON that usually holds the right result, so parsing the whole response breaks. This pattern appears when JSON is asked for in the prompt rather than through the Claude API's structured outputs.